**Reviews in the background, research only on request**

Keeping review work out of the main conversation was the effect of one change in Claude Code 2.1.218. The review moved to a background subagent while still treating stacked slash commands as its target, and the command concerned is `/code-review`. A second change in that version ended Claude's practice of starting deep research by itself. A user who wants it has to invoke it by hand with `/deep-research`.